`thinking.type` is the mode selector for Claude's thinking in a Messages API request, listed as `create.thinking` on `messages/create`. It takes one of four strings:

| Value | Result |
| --- | --- |
| `"adaptive"` | Claude determines whether to think and how much |
| `"enabled"` | Deprecated extended thinking, run against a token budget |
| `"disabled"` | No thinking |
| `"between_tools"` | No up-front thinking; progress updates come back with text |

Support differs by model, and an unsupported value returns a 400 error. Only Claude Sonnet 5.5 accepts `"between_tools"`.